After archiving a dream through the Claude API's research-preview Dreams API, a client receives the job's record in the 200 response. Anthropic's example shows timestamps (`created_at`, `ended_at`, `archived_at`), identifiers (`id`, `session_id`), a `status`, and `type` set to `"dream"`. It also shows `inputs`, `outputs`, `instructions`, `output_behavior` and `usage`, plus a `model` holding `id` and `speed` and an `error` holding `message` and `type`. This record of an asynchronous memory-reorganizing job is the `BetaDream` object, returned by `POST /v1/dreams/{dream_id}/archive`.